To attach your own tracking labels to an agent in the Claude Managed Agents beta, store them as key-value pairs in `metadata`. To record what the agent does, fill in `description`. Neither is mandatory, and the same goes for `system`, `tools`, `mcp_servers`, `skills` and `multiagent`. Two things can't be left out of the configuration, a readable name and the Claude model, and they go in `name` and `model`.